The Claude Code errors `belongs to a different repository` and `is a leftover worktree` are fixed by passing a different worktree name to `--worktree`, the flag that creates a separate git working directory and starts Claude in it. You can also remove the directory and retry the original name, but only when two things are true: the directory holds no work to keep, and you didn't copy or move the project. Following a copy or move, reusing the name can fail with an `is already checked out` error.